The tunnel limit for a Claude Enterprise organization is 10 MCP tunnels. The count covers every tunnel that isn't archived, and each research preview tunnel in claude.ai is part of that count. Archived tunnels are left out of it. When the organization has used all 10 places, claude.ai displays "Limit of 10 tunnels reached".